A new hire is about to create the resources for the webhook demos and asks why she can't just run the setup command from the top folder, where all the demos are listed.

The folder is `managed-agents/self-hosted-sandboxes` in Anthropic's `claude-quickstarts` repository, and the command is `ant apply`, which creates Claude Managed Agents resources from files. Two of its behaviors explain why the webhook resources have their own `webhook-demo/` directory.

First, `ant apply` walks the directory it is given, so running it in the top folder would also create the four poller demos' resources. Second, it writes `claude-lock.json`, the record of resource IDs, beside the first directory it is run from, and finds that file again from any directory below. A lockfile in the top folder would capture the poller demos' IDs where their `start.sh` does not look. She should run `ant apply .` from `webhook-demo/`.